On the office network, Luis sees his larger Claude Code requests fail, while the same work succeeds from home. The network team confirms that an appliance inspects TLS traffic transparently, with nothing configured on his laptop.

Compression is a candidate cause. By default, Claude Code gzip-compresses large request bodies for Claude API, telemetry and artifact publish requests sent to `api.anthropic.com` on direct connections. It skips compression when requests go through a proxy, when a client certificate is configured, or when `NODE_EXTRA_CA_CERTS` is set. A TLS-inspecting proxy that Claude Code can't detect may still receive compressed requests and mishandle them.

Setting `CLAUDE_CODE_GZIP_REQUEST_BODIES` to `0` turns the compression off:

```bash
export CLAUDE_CODE_GZIP_REQUEST_BODIES=0
claude
```